The alts-brief skill in Anthropic's Claude for Financial Advisors plugin triggers on the command "/alts-brief" and on several natural phrasings. These include "alts brief", "prep the [client]'s alts review", "what's going on with [client]'s PE/private investments" and "how's [client] doing on their alts", where [client] stands for the client's name and "alts" means alternative investments. The list is not closed: any request to review a household's alternative investment positions before a meeting also triggers the skill.